# Code review: a tool loop on the Claude Messages API

The Python function below reads the parsed JSON of a non-streaming `POST /v1/messages` response and picks the next step.

```python
def next_step(message):
    if message["stop_reason"] == "end_turn":
        return "done"
    return "run_tools"
```

**Comment 1: the fallback is too wide.** The `stop_reason` field, which gives the reason the response stopped, has eight values: `end_turn`, `max_tokens`, `stop_sequence`, `tool_use`, `pause_turn`, `refusal`, `model_context_window_exceeded` and `schema_enforcement_failed`. Treating `end_turn` as finished is right, since it marks a natural stopping point. The value that says the model called one or more tools is `tool_use`, and the tool branch should test for it by name.

**Comment 2: one value forbids running tools.** With `schema_enforcement_failed`, the model's output didn't match the schema of the output format or strict tool. That response has to be discarded, and its tool calls must not be run. The submitted code would run them.

**Comment 3: paused turns need a resend.** `pause_turn` means the API paused a long-running turn. The caller continues it by sending the response back as-is in another request.

**Comment 4: null belongs to streaming.** The field is null only in the `message_start` event of a streaming response, so this non-streaming function needs no null branch.

Suggested revision:

```python
def next_step(message):
    reason = message["stop_reason"]
    if reason == "end_turn":
        return "done"
    if reason == "tool_use":
        return "run_tools"
    if reason == "pause_turn":
        return "resend_response_as_is"
    if reason == "schema_enforcement_failed":
        return "discard"
    return "handle_" + reason
```

The last line routes the four remaining values to handlers of their own.